**From a terse request to a full instruction**

"ask todd to do the PSR for oracle" identifies a person, a report and a deal only in shorthand. In an example published by Anthropic, Claude resolves "todd" to Todd Martinez (Finance lead), "PSR" to the Pipeline Status Report, and "oracle" to the Oracle Systems deal ($2.3M, closing Q2). The claim attached to the example is that this decoding needs no clarifying questions or round trips, on the condition that memory has been populated. It appears in the README of the productivity plugin, in the knowledge-work-plugins repository.